**A zero-retention option that excludes PHI**

Claude Opus 5.6 and the 5, 5.1 and 5.2 versions of Claude Fable and Claude Mythos are Covered Models, which need 30-day retention unless the organization qualifies for zero data retention (ZDR). One ZDR option for them on the Claude API has two conditions. First, the organization has to qualify for it and set it up. Second, workspaces using it are off limits for protected health information, as the service falls outside the Business Associate Agreement. This option, still in beta, is EFS ZDR, set up through Enterprise Frontier Safeguards.